**Suppose I go in and rewrite a paragraph by hand partway through a doc-coauthoring session, then ask Claude to read the file. Does the skill say what Claude should do with my edits?**

It does. The doc-coauthoring skill, part of Anthropic's anthropics/skills GitHub repository, covers this in Iterative Refinement, the step where a drafted section is revised from your feedback. If you edit the document directly and ask Claude to read it, Claude is told to mentally note the changes you made and keep them in mind for future sections, because those changes show your preferences. The skill's preferred route is for you to describe changes, for example "Make the third paragraph more concise", which Claude is told to request when drafting the first section.